An interior-design planner has a side panel titled "Designer's notes", meant to fill with the agent's reasoning about paint and lighting. The developer requested thinking previews on the Claude Managed Agents stream, and the panel is still blank.

It will stay blank, because `agent.thinking` is a progress signal and carries no content. When `event_deltas[]` includes `agent.thinking`, the stream emits only an `event_start`, meaning "thinking has started". No `event_delta` events follow it, and the buffered `agent.thinking` event that concludes the preview holds no thinking content either.

The signal suits a status line such as "Considering options". With the Python SDK, the planner can request it next to previews of the reply text:

```python
stream = client.beta.sessions.events.stream(
    session_id=session.id,
    event_deltas=["agent.message", "agent.thinking"],
)
```

When an `event_start` arrives whose `event.type` is `agent.thinking`, the panel shows the status line. Incremental text comes only for `agent.message`.